**Q: I've always grabbed the first item of `response.content` to get Claude's answer in Python. Is that still fine?**

Don't rely on position. A Claude response may lead with a thinking block, in which case the first item in `response.content` isn't the text you want. Select blocks by their `type` instead and join the ones marked `"text"`. The Claude Cookbook notebook "Best practices for using vision with Claude", whose code calls `claude-opus-5-5` through the Anthropic Python SDK, uses this helper:

```python
def get_response_text(response):
    return "".join(block.text for block in response.content if block.type == "text")
```

Pass it the object returned by `client.messages.create`. It skips any block that isn't text, so it works whether or not a thinking block comes first.